**Why reasoning clusters at the start of a Claude tool loop**

Logs from an agent on the Claude API often show substantial reasoning on the request that follows the user's message and little or none afterward. That distribution is typical for thinking with tool use on supported models such as Claude Sonnet 5.5. When a request has nothing to do except handle tool results, thinking can be skipped entirely. Raising the setting doesn't rule this out, because the skip is possible at every effort level, `xhigh` and `max` included.